**What's the `evaluation` object on Managed Agents tool-use events for, and should my parser throw if it contains something I haven't seen?**

It carries a `type` and a `reason_code`, and both are worth logging for audit. For instance, when the server denies a call under the `auto` permission policy in Claude Managed Agents, `evaluation.evaluated_permission.reason_code` is `'high_risk'` or `'indeterminate'`.

Your parser should not throw. Branch on the values you know and pass any unrecognized `type` or `reason_code` through unchanged. Logging the whole object keeps unknown values in the record without special handling. In TypeScript, inside your tool-use handler:

```ts
console.log(event.id, JSON.stringify(event.evaluation))
```

To decide whether to send a `user.tool_confirmation`, use the event's `evaluated_permission === 'ask'` check.